**Telling write access from read-only access in a Claude Tag Bundle**

Whether a Claude Tag Bundle lets Claude write to a GitHub repository or only read it shows in which array holds the repository in the Claude API's beta Get Bundle Repositories response. Take this excerpt:

```json
{
  "read_only_repositories": ["acme/docs"],
  "repositories": ["acme/api", "acme-labs/*"]
}
```

Here `acme/docs` is read-only and `acme/api` is writable. Read-only grants go in `read_only_repositories`. Anything with write access appears in exactly one place, the field named `repositories`.